**Flag for Review in discover-brand triage**

Flag for Review is one of the triage outcomes in the discover-brand skill of Brand Voice, a Tribe AI plugin for Claude Cowork. Three kinds of brand material receive it. The first is sources with conflicting information. The second is STALE sources, meaning outdated content superseded by newer versions, that teams may still be referencing. The third is sources with high specificity but low authority, where the guidance is detailed and actionable but its author ranks low in organizational authority.